**Comparing the Two Groups of Terminal49 Tools**

The Terminal49 plugin for Claude, which tracks ocean shipments and containers, offers 13 tools. Sorting them by name produces two groups: seven that mention containers and six that do not.

| Container tools (7) | Other tools (6) |
|---|---|
| `get_container` | `get_shipment_details` |
| `get_container_route` | `list_shipments` |
| `get_container_transport_events` | `list_tracking_requests` |
| `list_containers` | `get_supported_shipping_lines` |
| `search_container` | `list_parties` |
| `track_container` | `search_docs` |
| `summarize_containers` | |

Containers account for the larger share of the toolset. Three of the seven container tools start with `get_container`: the plain `get_container`, plus variants ending in `_route` and `_transport_events`. The other four pair the word container with a different verb each time: list, search, track and summarize.

The six remaining tools spread across more subjects. Two name shipments (`get_shipment_details` and `list_shipments`), one names tracking requests (`list_tracking_requests`), one names shipping lines (`get_supported_shipping_lines`), one names parties (`list_parties`), and one names docs (`search_docs`).

A few verbs cross both columns. The `list_` prefix appears once among the container tools and three times among the others. The `search_` prefix appears once on each side, in `search_container` and `search_docs`. The `get_` prefix appears three times for containers and twice elsewhere. Seven plus six gives the full count of 13 tools shown on the Terminal49 listing in the Claude marketplace.